"S&P Global's AI innovation engine" is the phrase that a Claude marketplace listing uses for Kensho. The listing credits Kensho as the builder of a plugin offering flexible access to S&P Global data for open-ended, complex workflows, and that plugin is called S&P Global - Adaptive Retrieval.